**Q: I'd love to point at one specific line in an html-plan code block and say "watch out here." Can I? And how long should these blocks be anyway?**

Add a `doc-pin` inside html-plan's `doc-code` block. `line="N"` uses the number shown in the gutter, and `old="N"` targets a removed line. A pin takes `tone="info|warn|risk|ok"` and says in a clause what the line is.

```html
<doc-code src="server/src/mail/send.ts" lines="20-34" hl="27">
  <doc-pin line="27" tone="warn" title="Throws on a refused address">The worker must catch this.</doc-pin>
</doc-code>
```

The html-plan skill puts a block at 10 to 25 lines. For display, `hl="4-5,9"` highlights lines, `wrap` soft-wraps long ones, `caption` adds a line under the header, and `collapsed` starts the block closed.